Once a user hands over a custom protocol template, the clinical-trial-protocol skill in Anthropic's anthropics/healthcare repository needs a record of it and the user needs an acknowledgement. Claude's instructions are to note the path or name of the file, save a reference in the intervention metadata, and tell the user that the template was received and will be used in protocol generation. The Clinical Trial Initialization Skill keeps that reference in the field named `user_provided_template`.